Marta is writing a small C++ service on a Linux server for a tutoring company, and she needs to know how to start Zoom's video toolkit and shut it down again. The Linux API reference in the partner-built Zoom plugin's video-sdk skill (in Anthropic's knowledge-work-plugins repository) identifies `IZoomVideoSDK` as the main interface of the Zoom Video SDK for Linux. It has two lifecycle methods. `initialize` takes a reference to a `ZoomVideoSDKInitParams` struct, which holds the startup settings, and `cleanup` takes no arguments. Each returns a `ZoomVideoSDKErrors` value, so Marta has a result to check at both ends of the program's life.

```cpp
void run(IZoomVideoSDK* sdk, ZoomVideoSDKInitParams& params) {
    ZoomVideoSDKErrors startResult = sdk->initialize(params);
    // session work goes here
    ZoomVideoSDKErrors endResult = sdk->cleanup();
}
```